**Worked example: one recipe importer, three web fetch definitions**

An app imports recipes from links that users paste, using Claude's web fetch tool through the Messages API. It ships to several deployments, and each needs an entry for the request's `tools` array.

*Deployment A: the Claude API with `claude-opus-5-6`.* Web fetch is available through the Messages API on all models here, as it is on Claude Platform on AWS and Claude Models on Google Cloud (Anthropic managed). The team picks the latest version for dynamic filtering, in which Claude runs code to discard irrelevant page content before it enters the context window. That feature works with Claude 4.6 and later models and Claude Mythos Preview.

```json
{"type": "web_fetch_20260318", "name": "web_fetch"}
```

A Microsoft Foundry deployment hosted on Anthropic could take the same entry, since it supports every version of the tool on the Messages API.

*Deployment B: Microsoft Foundry hosted on Azure.* All models can fetch, but only with the basic version. The importer gets no dynamic filtering, response inclusion or cache bypass.

```json
{"type": "web_fetch_20250910", "name": "web_fetch", "max_uses": 5}
```

*Deployment C: a Claude API test build.* To compare token use with and without filtering, the team keeps the newest version and switches the feature off:

```json
{"type": "web_fetch_20260318", "name": "web_fetch", "allowed_callers": ["direct"]}
```

The `"allowed_callers": ["direct"]` setting is the off switch for dynamic filtering. It also bears on zero data retention (ZDR). The tool is ZDR eligible, with restrictions for Covered Models, yet `web_fetch_20260209` and later versions fall outside Legacy ZDR and EFS ZDR by default, and dynamic filtering is the cause. The definition in deployment A has that default.